**Q: I'm bridging a chat app to Claude Managed Agents, and my users love firing off three short messages in a row. I was going to build a local buffer that holds each one until the agent replies. Is that needed?**

For ordinary follow-ups, you can skip the buffer. A Managed Agents session queues user events on the server and works through them in order, so your bridge can forward the next message without waiting for a response to the previous one. Rapid follow-ups in a chat bridge are a good fit for this queuing.

Do handle two states where a `user.message` returns a 400: a call waiting on your client (`stop_reason: requires_action`, though with async tools the message is usually accepted) and a budget pause (`budget_reached`).